An on-call engineer at a payments startup is tired of bugs reaching production, and equally tired of review comments that run to a full screen without saying what to change. He wants short, sorted feedback on each pull request.

Code Review, one of the three agents in Anthropic's Claude Ship, uses multiple agents to find bugs that can break production. Each finding it posts states three things in a few sentences: the problem, the trigger, and the fix.

Findings carry one of three ranks: Important, Nit or Pre-existing. With those labels, he can read the Important findings first and see which ones are marked as Pre-existing.

Claude Ship uses AI and may miss bugs, security vulnerabilities or other issues, so a review with no findings doesn't prove that the code is free of them.